Lena, a litigator, set her own limit on how old borrowed court-rule material may get, but the author of a skill she installed declared a different limit. She wonders which one counts. The freshness policy that the Legal Builder Hub plugin's cold-start interview writes into her practice profile answers this: "When a skill's `last_verified` + `freshness_window` is past, or the user's threshold (above) is past — whichever is tighter — the skill-installer surfaces a warning before running."

Two limits therefore apply. One comes from the community skill's own `last_verified` and `freshness_window` values. The other is the user's threshold for that content category in the profile's `## Freshness reminders` table, where the procedural default is 12 months. If Lena's threshold is the tighter of the two, hers triggers the warning, and if the skill's is tighter, the skill's does. The warning appears before the skill runs.